Before recommending a warehouse site, a risk consultant wants to check it against storms, fire, flooding, earthquakes and crime. Cotality's MCP server, listed in the Claude marketplace, puts tools for these subjects under the `hazard-` prefix, a group of nine. Seven are risk tools:

```
hazard-get_crime_risk
hazard-get_earthquake_risk
hazard-get_fire_risk
hazard-get_flood_risk
hazard-get_hail_risk
hazard-get_lightning_risk
hazard-get_wind_risk
```

The remaining two share the prefix but are not named for a type of risk:

```
hazard-get_building_data
hazard-get_geocode
```

Each risk has its own tool, so the consultant's storm question maps to three separate names, for hail, lightning and wind. Crime appears in the same group as the physical perils. With nine of the server's 21 tools, `hazard-` is its largest group.